**Q: Does `/feedback` in Claude Code always go straight to Anthropic? We use Microsoft Foundry.**

Not in your setup. Normally `/feedback` sends the transcript and your description to Anthropic, and it offers to open a prefilled GitHub issue as well. Sending to Anthropic requires authentication.

On Microsoft Foundry, Amazon Bedrock, Google Cloud's Agent Platform, and other third-party providers, the command saves a local archive instead. It does the same when no Anthropic credentials are configured. You can send that archive to your Anthropic account representative. An organization's policy can also disable `/feedback`, and in that case the command answers that it's disabled.